**Q: I was hoping to script our whole Vertex AI rollout of the Claude Office add-in from the command line. Does the setup wizard do everything hands-off?**

A: One step stays manual. On the Vertex AI direct path of Claude for M365, the add-in authenticates through Google OAuth and calls Google Cloud Vertex AI directly, so it needs a Google OAuth client. Creating that client cannot be automated via CLI. The `/claude-for-msft-365-install:setup` wizard walks you through creating it in the GCP Console.

The wizard covers the rest: it enables the Vertex AI API, captures the OAuth client ID and secret for the manifest, generates the add-in manifest and handles Azure admin consent. Plan for someone with GCP Console access to take part in the run.